The tax or VAT ID field that can appear during Claude Console organization sign-up is optional. It is shown when the address entered is eligible for tax purposes, but its presence does not oblige the person to fill it in. An ID that was skipped at this stage can be added later on the Console's Organization page, once the organization has been created.